A developer advocate wants to contribute a sample program to a Go library whose code is mostly machine-generated. He would like a place where his hand-written file will not be touched by the tool that regenerates the code.

In the anthropics/anthropic-sdk-go repository, home of the Anthropic SDK for Go, two directories fit. CONTRIBUTING.md states that the generator will never modify the contents of the `lib/` and `examples/` directories. This matters because manual patches to the generated code, although they persist between generations, may result in merge conflicts with changes from the generator.

For a sample program, `examples/` is the directory to use. The generator does not modify any of its files, and contributors can freely edit them or add new ones.